Since the beta stage, companies across the ecosystem had been building on a new Model Context Protocol (MCP) spec together with the MCP community, Anthropic said on July 28, 2026. Anthropic ranked that spec among the most significant releases the protocol had seen up to that point. The release in question was the fifth spec release, MCP 2026-07-28.